**Decision guide: when Common Room's manager-report skill raises a coaching flag**

Coaching flags in the manager-report skill of the Common Room plugin apply only while preparing a 1:1 with one rep. A flag must cite its number and use the rep's own earlier weeks as the baseline, never other reps or the team. Claude says once that flags are "prompts for a conversation, not verdicts".

*Did the rep have no actions in the 8-week context before the last two weeks?* The label is "new or returning", since that data cannot separate a new rep from one back after a long gap. Low numbers are not flagged.

*Has `lastActionedAt` shown no action for 90+ days?* The rep is dormant and may have left the team, so Claude suggests checking. This field, the rep's latest action, is not limited to the query window.

*Are there page views in the window but 0 on every metric?* The rep is active but not acting.

*Is activity under half the rep's own average of the previous 4 weeks?* That is a big drop. Falling below last week alone does not qualify.

*Are sequence sends under a quarter of the rep's `contactsResearched`?* The flag is researching but not sending. Sends are counted with `records` and `filters.repMetrics: ["recordsAddedToSep"]` for the sequence destinations, which yields distinct contacts, a lower figure than `actions` would give.

*Is `tasksDisqualified` more than half of `tasksMarkedDone`?* The rep is disqualifying a lot.

*Is `tasksOpen` rising week over week while tasks done fall?* The backlog is growing. The change matters more than the size, because whole segments are often assigned automatically.

*Is a value over 10× the rep's own weekly average?* That usually means bulk or automated activity, and Claude says "verify before reading as performance".